Site managers at a construction firm ask a Claude API agent whether the forecast allows a crane lift. The developer wants to slip two notes into the loop, "this is your final lookup" and "so many seconds have passed", and isn't sure where each belongs.

The first note is a last-call message, sent on the turn before a cap on calls. The second is an elapsed-time clock. Either one can be sent as a new message. If they are instead written inside existing messages (the in-message form), their positions differ:

- **Last-call message:** at the end of each of that turn's tool results.
- **Clock:** at the end of the newest user message, leaving earlier clock readings as sent.

Some models treat harness text inside or straight after a tool result as a possible prompt injection, so the developer should check the target model's behavior before shipping either note.